**`billing:attribution`, `offline_access` and a lost exchange response**

`billing:attribution` and `offline_access` are OAuth scopes in Linked billing (beta, Claude Platform OAuth); the second one adds a refresh token. They decide how to recover when a code exchange times out, the customer is linked, and the response with the connection ID and OAuth tokens is lost. With `billing:attribution` alone, send the customer to approve again with the same scope, which returns the same connection ID and a new access token. If you also asked for `offline_access`, unlink the customer and have them link again.